The `events.send` method, found under `client.beta.sessions` in the Python SDK, delivers events to a Claude Managed Agents session. Its HTTP counterpart is `POST /v1/sessions/{id}/events`. The method takes the session ID first and then an `events` list, and every object in that list carries a `type` naming the kind of event. The example below uses `system.message`, a type that only certain primary models accept.

```python
client.beta.sessions.events.send(
    session.id,
    events=[
        {
            "type": "system.message",
            "content": [{"type": "text", "text": "Keep answers brief."}],
        },
    ],
)
```